**`numbers`, `list_numbers` and `number` in Zoom Phone scopes**

`phone:read:numbers`, spelled in the plural, is the Zoom Phone granular OAuth scope for Get a phone number. Its neighbors in the Zoom plugin's `granular-scopes.md` file, in Anthropic's knowledge-work-plugins repository, are `phone:read:list_numbers` for List phone numbers, `phone:update:number` for Update a phone number and `phone:delete:number` for Delete unassigned phone numbers. All four take an `:admin` or `:master` suffix.

```
phone:read:numbers:admin
phone:read:list_numbers:admin
phone:update:number:admin
phone:delete:number:admin
```